**Why your `~/.claude` instructions stopped loading in Claude Code**

If Claude Code no longer picks up the instructions you keep in `~/.claude`, check whether you have pointed it at a separate config directory. A breaking change in version 2.1.347, released December 14, 2026, made that situation skip them. You can restore them by writing `@~/.claude/CLAUDE.md` in the separate directory's `CLAUDE.md` and by linking its `rules` to `~/.claude/rules`. The variable that triggers the behavior is `CLAUDE_CONFIG_DIR`.